**Server-side fallback on a block before any streamed output**

Server-side fallback handles an early classifier block invisibly when streaming. If Claude Fable 5's safety classifier blocks the request before any output reaches the client, the stream begins with the response from the fallback model, Claude Opus 4.8. No fallback SSE (server-sent event) is emitted in this case. The feature is in beta on the Claude API and Claude Platform on AWS and is enabled with the `fallbacks` parameter and the `server-side-fallback-2026-06-01` header. To confirm that such a retry happened, check `usage.iterations` on the final message.